Replay protection in the jwt-bearer exchange for an Anthropic federation issuer means enforcing single use of a token's `jti` claim. This protection has a limit: it applies only to assertions that include `jti`, and a token lacking that claim is accepted with no single-use check. Whether enforcement is on for a given issuer is reported in the Anthropic Terraform provider by the `check_jti` boolean of the `anthropic_federation_issuer` data source.

```hcl
output "replay_protection" {
  value = data.anthropic_federation_issuer.idp.check_jti
}
```